While trying out his weather-station server, Dmitri notices two habits. A mistyped station ID returns only "Bad Request," and a date in the wrong format is quietly accepted. He intends to submit the server to Anthropic's directory as an MCP connector, a server whose tools Claude calls.

Both habits fall under the functional quality criteria. Every tool must return a successful response when called with valid parameters, and generic errors such as "Internal Server Error" or "Bad Request" with no detail fail review. The server should validate inputs and return actionable error messages instead of silently accepting invalid data.

Dmitri changes the station error to say that the ID wasn't found and what a valid ID looks like. He rejects malformed dates with a message stating the expected format. Then he calls each tool with valid parameters to confirm that it succeeds.